**I picked the manual flow for my MCP tunnel on Claude Platform. Will Anthropic issue the certificate, or is that on me?**

That part is yours. In the manual flow no setup component runs, so every provisioning step falls to you:

1. Copy the tunnel token from the Claude Console.
2. Generate a CA and a server certificate signed by it, for example with `openssl`.
3. Register the CA in the Console.
4. Supply the token and the certificate as secrets to the tunnel stack, meaning the cloudflared and proxy containers.

The token authenticates cloudflared's outbound connection, and the proxy presents the certificate during inner TLS with Anthropic's back end. MCP tunnels on Claude Platform are in research preview.